# Case study: the contractor whose Claude Code tasks kept firing

An engineering firm brought a contractor into its Claude Enterprise organization. The firm's primary owner had set up the organization's IP allowlist, a beta feature that owners and primary owners can configure. It limits the covered apps to specific IP ranges for everyone, owners included, so that a stolen sign-in is much harder to use.

The contractor signed in to Claude Code with a Claude account and created a cloud scheduled task that ran on GitHub events. When the project ended, the firm revoked the contractor's VPN access but left the membership in place.

From home, the contractor's Claude Code now showed a 403 API error:

```
Your IP address isn't in this organization's allowed range.
```

The firm assumed that this settled the matter, yet weeks later the task was still starting runs. That is expected behavior. A blocked user's cloud scheduled tasks keep starting on schedule or on GitHub events with no time limit, whether they are Claude Code cloud scheduled tasks or scheduled tasks in Cowork or the unified Claude experience. The contractor couldn't help, because a blocked user can't open or change these tasks in the Claude apps from outside the list.

The firm weighed two remedies:

- **For this person only:** remove the contractor from the organization, or take away any custom roles that grant the scheduled tasks permission.
- **For all members:** have an owner turn off the **Scheduled tasks** setting, found in the **Remote sessions** section of the Capabilities settings page under **Organization settings** in claude.ai. Scheduled tasks that belong to Claude in Slack can keep running.

Employees depended on their own scheduled tasks, so the firm removed the contractor.